**How a request reaches an MCP server through an MCP tunnel**

MCP tunnels on Claude Platform, which are in research preview, can be deployed with Docker Compose as two long-running containers: `cloudflared` and `mcp-proxy`. Following one request through them explains most of the configuration.

The `cloudflared` container takes the tunnel token from the `TUNNEL_TOKEN` environment variable and forwards incoming traffic to a local target:

```yaml
command: tunnel --no-autoupdate run --url http://localhost:8080
environment:
  - TUNNEL_TOKEN
network_mode: "service:mcp-proxy"
```

The address `localhost:8080` works because `network_mode: "service:mcp-proxy"` puts cloudflared inside the network namespace of the proxy. The `--url` flag names the forwarding target. In the manual install, the one done without programmatic access, no ingress rules are pushed, so omitting the flag leaves cloudflared without a route and every request gets a 503.

On port 8080 the proxy accepts plain WebSocket. The TLS handshake, called the inner TLS handshake, takes place within that WebSocket stream and uses the certificates configured for the proxy. Anthropic checks that handshake against the certificate authority (CA) registered in the Claude Console.

Routing depends on two fields in `config/mcp-proxy.yaml`. The proxy removes the suffix given by the required `tunnel_domain` field from the incoming hostname, and then looks up the remaining subdomain in `routes`. That field is a flat map whose keys are subdomains and whose values are upstream URLs. With the tunnel domain `abcd1234.tunnel.anthropic.com`, the hostname `echo.abcd1234.tunnel.anthropic.com` reduces to `echo`, and the entry `echo: http://hello-mcp:9000` sends the request to the sample MCP server.